Per-lever diffs are how `/claude-api cost-optimize` hands over its Claude API cost changes. A lever is a single way of reducing spend, such as prompt caching or the Batch API, and each one is delivered as a separate diff so that its effect can be attributed to it. Every diff also carries exactly one status tag from this set: *applied and measured*, *proposed*, or *needs an eval*.